A teacher in Osaka on a paid Claude plan had seen American users getting current information from the internet and wondered when it would reach Japan. Claude's web search launched in the United States in March 2025. As of Anthropic's April 15, 2025 announcement, it was also available in Brazil and Japan, and it was automatically enabled for paid plans in those regions, so the teacher had nothing to switch on. Her brother, whose employer used Claude for Work, was in a different position. For those organizations, a Claude for Work administrator had to enable web search for the organization in settings.